**Writing a postmortem for a KMS outage. What happened to our Claude Platform data during it?**

**Answer:** There are three separate effects for a workspace with a customer-managed key (CMEK), the key that Anthropic uses to encrypt your data and that lives in your own key management service.

1. Data that was already stored is unchanged.
2. Once the key stops working, Anthropic can't decrypt what it protects until your key management service can be reached again.
3. Records that Anthropic can't encrypt during the outage aren't kept.

The second effect ends when the service is reachable again, but the third leaves a gap, because those records weren't kept. CMEK works with AWS KMS, Google Cloud KMS, and Azure Key Vault, through Enterprise Frontier Safeguards (beta) or Enterprise Data Controls.